**Q: I'm picking up a clinic case halfway through the term. What's the difference between `--read` and `--summary` in /client-comms-log?**

Both are modes of the /client-comms-log skill in Anthropic's legal-clinic plugin, and they differ in how much they condense. The `--read` mode prints the most recent N entries from the case's log, with a default of 5. The skill describes it as useful when picking up a case mid-semester, as you are, or before a client call. The `--summary` mode produces a single paragraph covering the most recent contact, the total number of entries, the common medium, any open action items on the student side and any unanswered communications. That summary feeds two other skills in the plugin, /semester-handoff and /status.